**Stytch MCP Server: public token and secret tools**

The Stytch MCP Server, supplied by the Stytch plugin in the Claude marketplace so that AI assistants can programmatically manage a Stytch Project, lists three tools for public tokens and two for secrets:

```
createPublicToken
getAllPublicTokens
deletePublicToken
createSecret
deleteSecret
```

Public tokens can be created, retrieved as a full set and deleted. For secrets, the listed operations are creation and deletion.